**In-place rebuilds of a custom eval page**

An in-place rebuild regenerates the same `.html` file each time a step or round finishes, and it is how custom eval and hillclimb pages in the `claude-api` skill stay current. No new file is produced per step. If a round is still running when the page is built, that round carries the label `N/M cases`. Anything long on the page starts out collapsed.